**Anyone have a simple script to stop Claude Code from running `rm`?**

Run this as a `PreToolUse` hook on Bash. Claude Code passes the event's JSON on stdin, and exit code 2 blocks the tool call:

```bash
#!/bin/bash
input=$(cat)

command=$(jq -er '.tool_input.command // ""' <<<"$input") || { echo "Blocked: can't read hook input" >&2; exit 2; }

if [[ "$command" == rm* ]]; then
  echo "Blocked: rm commands are not allowed" >&2
  exit 2
fi

exit 0
```

It blocks two things: commands that start with `rm`, and any input that `jq` can't read. A missing command turns into an empty string, which matches nothing. The final `exit 0` makes no decision, so every other command goes through the normal permission flow.